**Q: Do I still have to hand-write JSON Schema for every tool if I switch to the Claude Agent SDK in Python?**

No. Hand-written JSON Schema is how you describe a tool when you work with the raw Messages API. In the Agent SDK's Python API, you define a tool with the `@tool` decorator and ordinary Python types instead. A tool here means a capability that the model can choose to call in the middle of a turn. Simpler tool definition is one of the advantages Anthropic's Agent SDK workshop lists for the SDK, although the same tools can still be built against the Messages API if you are willing to write the schemas yourself.